**Required header fields of the variant manifest**

The header of the variant manifest in Anthropic's claude-for-manufacturing plugin has five required fields. `contract_version` is an integer. `site` names the plant the study belongs to, and even a hand-authored manifest carries it. `study_ref` ties the variants to a trade study. `parameters_varied` lists the parameters being varied. `variant_count_confirmed` is a boolean recording whether the engineer approved the variant count before generation.

```yaml
contract_version: 4
site: Fairview
study_ref: TS-2026-014
parameters_varied:
  - { name: wall_thickness, unit: mm, range: [3.0, 5.0], step: 0.5 }
variant_count_confirmed: true
```